**Q: Our identity provider ignores `resource` and always puts its own app identifier in `aud`. Should I change the `resource` in my MCP server's metadata to match? And can our three MCP servers share one app registration?**

No to both. When an authorization server always uses its own identifier as the token audience, your Model Context Protocol (MCP) server should compare the audience with that identifier during token validation. Keep your server's URL as the `resource` in the Protected Resource Metadata (PRM) document, which tells clients which authorization servers you trust:

```json
{
  "resource": "https://your-server.com/mcp",
  "authorization_servers": ["https://auth.your-server.com"],
  "scopes_supported": ["mcp:tools"]
}
```

The identifier must belong to one MCP server only, since each server must reject tokens that weren't issued for it. Give each of your three servers its own application registration.